**How tight can my output cap be at xhigh?**

*Planning an agent on the Claude Messages API with adaptive thinking and `xhigh` effort. Final answers are short, so I was going to keep `max_tokens` small.*

Give it more room than the answer alone suggests. `max_tokens` is the output limit, and with adaptive thinking at `high` effort and higher (`high`, `xhigh` and `max`), Claude is more likely to use all of it. At `max` effort, thinking has no length limit apart from `max_tokens`.

This Python SDK request turns on adaptive thinking for Claude Opus 5.6 and sets the limit to 16000:

```python
client = anthropic.Anthropic()

response = client.messages.create(
    model="claude-opus-5-6",
    max_tokens=16000,
    thinking={"type": "adaptive"},
    messages=[{"role": "user", "content": "Plan the steps of this migration."}],
)
```

Check `output_tokens` in the response's usage on real traffic to see how close you get to the limit.